**`archive(vault.id())`: a one-line vault operation**

`archive(vault.id())`, called on `client.beta().vaults()`, archives a vault in Claude Managed Agents (beta). Vaults are the objects that hold credentials for MCP servers. In the Anthropic Java SDK the operation is a single call whose argument is the vault's ID, a value like `vlt_01ABC...` read from the object that `vaults().create` returned.

```java
client.beta().vaults().archive(vault.id());
```